TTL, the time to live of a cache entry, defaults to 5 minutes under automatic prompt caching in the Claude Messages API. Adding `"ttl": "1h"` to the top-level `cache_control` field extends it to one hour:

```json
{ "cache_control": { "type": "ephemeral", "ttl": "1h" } }
```

Tokens written with the longer TTL are charged at 2 times the base input token price. Leaving `ttl` out keeps the 5-minute default. The top-level field is not available on Amazon Bedrock (`bedrock-runtime`).